The discover-brand skill of Tribe AI's Brand Voice plugin for Claude Cowork applies a recency focus. For operational, conversational and contextual sources it concentrates on content from the last 12 months, and it searches further back only when looking for explicit brand documents such as style guides and brand books. Any source older than 12 months that is not ranked AUTHORITATIVE gets flagged, because it may reflect outdated positioning.